**Q: Can I drop our API key into my Claude plugin's `.mcp.json` so users don't have to sign in?**

No. Never put API keys or other secrets in `.mcp.json`, the file at the plugin root that points to your remote MCP server. Every person who installs the plugin receives its files, so the key would go to all of them.

Reference the server by URL instead:

```json
{
  "mcpServers": {
    "expenses": {
      "type": "http",
      "url": "https://mcp.example.com/mcp"
    }
  }
}
```

The URL here is a placeholder for your own server's address. On claude.ai and in Cowork, users add or connect the entry from the plugin's **Connectors** tab and sign in through your server's OAuth flow.